`/connection-check` is a slash command in the FXMacroData plugin, which is listed in the Claude marketplace and offers official economic data. The command checks two things: the hosted FXMacroData connection and the no-key USD catalogue, where USD means US dollar. Among the plugin's six commands, it is the one concerned with checking the connection rather than with research.